**Another team renamed a tool behind our AgentCore Gateway. Our agent config is untouched, so nothing changes for us, correct?**

An untouched config is the problem. In Claude Managed Agents on Amazon Bedrock (beta), an entry in an MCP toolset's `configs` (C#, Go: `Configs`) applies only with the tool's exact gateway name, `<target>___<tool>`. If your entry still has the old name and it matches no tool, no error is raised and the renamed tool follows the toolset's `default_config`.

A tool that you meant to disable can then be enabled. Under the `auto` or `always_allow` permission policy, a call that you meant to hold for approval can run without it. Compare your entry names with the gateway's tool list now, and again whenever its targets or tools change.